**Q: Should the system prompt include a "Tools you have" list as a reminder? Ours summarizes each function in a sentence or two.**

Delete it. On the Claude API, the tool schemas you pass in `tools` already render into the request, so the definitions are in front of the model without any help from `system`. A prose recap repeats that information and inflates the prefix, meaning the opening part of the request that is sent on every call.

Watch the rollout, because this change edits `system`. Apply it to new conversations where your harness allows. A conversation already in flight pays for a restarted prompt cache and, on models that run the preserved-thinking check, ends up with invalid thinking blocks in its history.